**The `/logout` command in Claude Code**

`/logout`, typed at the Claude Code prompt, logs the user out so that they can authenticate again.

```text
/logout
```

The command has a second effect: it resets the first-launch setup state. As a result, the next time the user runs `claude`, Claude Code walks through both login and setup once more.